**`sensitivityLabels` and the remote Microsoft 365 connector**

The `sensitivityLabels` list of blocked Microsoft Purview labels is a setting of the local Microsoft 365 connector in Claude Desktop. It doesn't block content on the remote Microsoft 365 connector. If a Claude Enterprise organization has connected the tenant, a remote connector entry follows the labels that this organization blocks, whatever the local entry's list contains.